Diego is three weeks into his first programming job. When he wants Claude Code to look at a particular file, he describes it in a roundabout way: "the login one, somewhere under the auth folder, I think it's TypeScript." He wonders whether there is a direct way to name it.

Claude Code has a short syntax for referencing a specific file in a prompt: the `@` character followed by the path, in the form `@path/to/file`. For Diego's login file, the reference is `@src/auth/login.ts`, and he can place it within an ordinary sentence:

```text
Login fails for users with no email. The check is in @src/auth/login.ts. Make it handle that gracefully.
```

Claude can search the codebase without such a hint, but naming a file that Diego already knows is faster and uses fewer tokens.